**Q: We've had a nightly data sync running as a scheduled deployment in Claude Managed Agents, and my understanding is that we can put it on hold or run it early whenever we like. Have I got that right?**

Yes. A scheduled deployment, the public beta feature from June 9, 2026 that runs a Claude Managed Agents agent on a cron schedule, can be paused, resumed, or archived at any time. You can also trigger extra runs on demand. For your nightly data sync, that means pausing the deployment when you want it on hold and resuming it afterward. If you need a sync in the middle of the day, trigger an additional run rather than waiting for the schedule to fire. Archiving is available too, whenever you choose.